**Fast mode, rate limits and the prompt cache**

Fast mode, set with the `speed` field on a Claude API request, needs two checks before use: how it is rate-limited, and whether fast and standard speed share cached prefixes. If the prefixes are not shared, a request that falls back to standard speed after a 429 rate-limit response also meets a cold cache. The application should plan for 429s.